Weekly supermarket flyers go stale after seven days, so a price-comparison app keeps its own table of upload dates to remember which flyers Claude should stop seeing. Claude Platform's Files API can attach a lifetime at upload instead, through the `expires_in_seconds` parameter.

The value is a whole number of seconds counted from the upload, from 3,600 (1 hour) to 7,776,000 (90 days). Seven days is 604,800 seconds. In the TypeScript SDK (0.119.0 or later, no beta header):

```typescript
const flyer = await client.files.upload({
  file: await toFile(fs.createReadStream("flyer.pdf"), undefined, {
    type: "application/pdf",
  }),
  expires_in_seconds: 604800,
});
```

A one-day offer would use `86400`. The value can't be changed later, so a promotion that might be extended needs a longer setting from the start. A message that references an expired file fails, and expiry is not a guaranteed-deletion control.